Two weeks ago Farid, a culinary school instructor, spent a long AI conversation redesigning his food costing course for lesson 2 of Claude Academy's AI Fluency for Educators course. He has reached Lesson 4 and dreads retyping all that background from memory.

Retyping is unnecessary. The Lesson 4 exercise, "Creating Learning Materials," is estimated at 50 minutes and offers two ways to carry context forward. Farid can continue his course (re)design conversation from lesson 2, or he can output a summary of that conversation and use it as input for a new one. He can also share the course's video transcripts with his AI partner; the exercise points to Lesson resources for those. Building on that context, he creates one or more learning materials, because established context makes each new workflow better than starting fresh.